`anthropic-version`, `anthropic-beta` and `anthropic-workspace-id` are the three headers listed for List Agent Versions, the beta Managed Agents endpoint of the Claude API at `GET /v1/agents/{agent_id}/versions`. All three are marked optional. `anthropic-version` and `anthropic-workspace-id` are strings, while `anthropic-beta` is an array of AnthropicBeta values. The endpoint's example requests set `anthropic-beta` to `managed-agents-2026-04-01`.